**Q: I inherited code that sends the beta header `fine-grained-tool-streaming-2025-05-14` to the Claude API. Nobody remembers why. What was it for?**

That header switched on fine-grained tool streaming, which Anthropic launched in beta on June 11, 2025. With it enabled, Claude could stream tool use parameters, meaning the input values it writes when calling one of your tools, without buffering and without JSON validation. Whoever added the header wanted those parameters to arrive unbuffered.

Note the second half of that description: the streamed parameters were not validated as JSON, so check how your code handles them. The date inside the header name, 2025-05-14, is simply part of the identifier and differs from the June 11 launch date.